**Q: Which Compliance API project calls return which "not found" wording, and does either one prove the project is gone?**

Both are 404s with the type `not_found_error`, and the endpoint determines the text:

| Call | Message |
| --- | --- |
| Project detail, attachments, collaborators | `No project is found with the provided id.` |
| `DELETE /v1/compliance/apps/projects/{project_id}` | `No project found with provided id, or it has already been deleted.` |

Neither is proof. Normally the project ID does not exist or the project was deleted. However, the API doesn't return every project in the new projects experience, so either message can appear for a project that still exists. Reconcile against recent `claude_project_created` or `claude_project_deleted` activities in the Activity Feed.